**`POST /analytics/raw/incidents` in the PagerDuty REST API**

`POST /analytics/raw/incidents` returns per-incident rows with derived metrics. It belongs to PagerDuty's analytics endpoints, which are available on some plan tiers only. The results are cursor-paginated: the response contains a `last` value, and that value is passed back as `starting_after` in the body of the next request. The pagerduty-api skill reference in Anthropic's claude-tag-plugins repository documents this.

```
POST /analytics/raw/incidents
response: last  ->  next request body: starting_after
```